When monthly spending nears its cap, a wedding-planning concierge downgrades live chats from Claude Fable 5.2 to the lower-priced Claude Opus 5.5. Dashboards show that the first reply after each downgrade is slower and costs more than expected.

This is expected. Claude Opus 5.5 can't read Claude Fable 5.2's thinking blocks, which hold the model's reasoning from earlier turns. The API drops them before the model receives them, the request succeeds, and the dropped blocks aren't billed. Text and tool calls remain, but later turns run without Claude Fable 5.2's reasoning, and cost and latency are higher on the first turn after the switch.

Upgrades behave differently. Claude Fable 5.2 reads Claude Opus 5.5's thinking blocks, so a chat that moves from `claude-opus-5-5` onto `claude-fable-5-2` keeps its earlier reasoning.